An operations analyst at a logistics firm wants a script that walks through the team's documents in Zoom and records their details. A later version should also start a new document each week. He needs to know which permission covers which job.

The classic OAuth scopes reference in the Zoom plugin for Claude (in the `anthropics/knowledge-work-plugins` repository) splits this work across two scopes, the named permissions a Zoom app holds. `docs:read:admin`, described as "Get basic info of the file", is associated with "List all children of a file" and "Get metadata of a file". That matches his first script. `docs:write:admin`, described as "Edit basic info of a file", is associated with "Create a new file" and "Modify metadata of a file". The weekly document calls for that second scope, since creating a file is listed there.